**Glossary for keep-tail compaction on Claude Platform**

*Keep-tail compaction.* A way of using on-demand compaction when the latest exchanges of a conversation have to stay verbatim. Earlier turns are reduced to a summary, and the last few turns follow that summary word for word. The feature is in beta and requires the beta header `compact-2026-09-04`.

*Turn.* One `user` message together with the assistant's reply to it.

*Cut point.* A position in the message history that the developer picks. Messages ahead of it go to be summarized, and messages from it onward are retained. The Claude API has no parameter for selecting the retained turns, so the cut point exists only in application code.

*Compaction request.* A Messages API request that includes the field `"compaction": { "type": "summarize" }`. The API summarizes all of the messages that such a request carries. A compaction request holding the complete history therefore folds the newest turns into the summary along with the oldest ones, which is why keep-tail compaction puts only the older messages in `messages`.

*Compaction block.* What the compaction request returns. It takes the place of the older messages and goes at the front of the next request.

*Kept turns (the tail).* The turns that were left out of the compaction request. They are sent back without edits, just as the history holds them, and any thinking blocks in them go along.

*Continuing request.* The first request after compaction. Its order is fixed: the compaction block, then the kept turns, then the new `user` message. It carries the `compact-2026-09-04` header, just as the compaction request does.